Claude's expanded interactive connectors, announced by Anthropic on November 10, 2026, let Claude work in tools that a user has open. The user can ask Claude to change an open page, row or file, and approves what Claude does in the same way they approve a connector's actions. Each change shows up in the tool as Claude makes it, which means the user can carry on working right alongside Claude.